An onboarding pipeline at a digital marketing agency provisions each new client with a series of `ant beta:organization` commands: create a workspace, add members, then list API keys. To keep it working on GitHub Actions, the developer fetches a new identity token before every single command.

The repetition comes from authenticating through the workload identity federation environment variables, such as `ANTHROPIC_FEDERATION_RULE_ID` and `ANTHROPIC_IDENTITY_TOKEN_FILE`. In federation, the CLI exchanges a JWT for an access token. By default a JWT with a `jti` claim, which GitHub Actions tokens have, is accepted once, so each new process needs a fresh JWT in the file.

For several `ant` commands, the developer should use a federation profile instead of the environment variables. The profile saves the access token between commands, which suits a pipeline step that calls the Admin API through the CLI many times in a row.